**Projects in the Compliance API: endpoints, ordering, and tags**

In claude.ai, a project keeps related chats together with custom instructions, knowledge base content, and attachments, which are files or text documents. Claude Enterprise organizations read projects through four Compliance API endpoints, using a Compliance Access Key with the `read:compliance_user_data` scope.

| Endpoint | What to know |
| --- | --- |
| List projects | Sorted by creation date ascending, with no tags in the results |
| Get project details | Includes the project's `tags` object |
| List project attachments | Sorted by `created_at` ascending, then by `id` for ties |
| Get project document content | Returns the plain text of a project document |

No separate set of endpoints is needed for the new projects experience, in which Claude carries out the work in remote sessions. The same calls return those projects. One difference affects ordering: their attachments are sorted by file path, not by `created_at`.

Tags are key-value pairs, such as a cost code. Because only Get project details returns them, an inventory of tags across projects needs a details call for each project. The `tags` object is never `null`. A deleted project gives `{}`, as does an organization that isn't eligible for tags, among other cases. If the tags can't be read, the request returns a 503 error.

The `updated_at` timestamp is an unreliable signal for tag edits, since a tag change might not move it. The Activity Feed records such changes as `claude_project_tags_updated`. Each of these activities identifies the changed tag keys by ID alone and never includes a key's text or a tag's value.